# The script as a boundary

In a Claude Managed Agents session with async tools (a beta feature, header `managed-agents-2026-04-01`), tool use passes through two layers. The agent starts scripts, and scripts make calls to tools.

Both layers are enforced. A script has no direct access to files, the network, or credentials; it reaches them only by making calls. The agent, for its part, cannot skip the script. When it calls one of its tools outside a script, nothing runs, no event is recorded, and the agent receives an error. A call from the agent or from a script to a tool that the session does not have, such as a removed tool, ends the same way. One failure differs: calling a tool of an MCP server that the API couldn't use also fails, but events can appear for it.

Since the scripts do the work, the agent needs a rule for when to act again. After a response that only starts scripts, or that uses no tool, it waits. Output from a script ends the wait, and so does a script ending or a message arriving. Messages come from you or from inside the session: a subagent's reply, a follow-up from the primary thread, or the notice that a workflow run ended. A call becoming an MCP Task can end the wait too. There is no wait at all when a script fails to start or when a response that starts scripts is cut off.

Routing calls through scripts does not give them more time. A `bash` call has about 5 minutes. An MCP tool call has about 4, or about 5 if the MCP server keeps streaming its response. Async tools alter the value of just one limit, the time limit for a call that becomes an MCP Task.